`assistant` is the only message role that may contain thinking blocks on the Claude API. A thinking block holds Claude's reasoning, and when one turns up in a `user` message the request fails with a 400 `invalid_request_error`:

```text
messages.{i}.content: thinking blocks may only be in `assistant` messages
```

To repair the request, put the block back in the assistant message that originally held it.